**I've got the Claude for Outlook manifest file saved. Where exactly do I upload it?**

Upload it in the Microsoft 365 Admin Center, signed in as an administrator:

1. Open admin.microsoft.com.
2. Go to Settings, then Integrated apps.
3. Select Upload custom apps, then Office Add-in.
4. Choose the option to upload a manifest file from your device, select the file you downloaded from `https://pivot.claude.ai/manifest-outlook.xml`, and upload it.

Assigning people, selecting Finish deployment, and granting Microsoft Graph admin consent come next. One known Microsoft issue affects organizations that use Microsoft Entra Privileged Identity Management (PIM): the Integrated apps page does not recognize roles activated through PIM, so deployment fails. In that case, use an admin account whose required role is assigned as permanently active.